**I've been treating terminated threads in Claude Managed Agents as paused ones that might pick up again later. Is that safe?**

No, those are two different states. In Claude Managed Agents (beta), each agent in a multiagent session works in a session thread, and an idle thread, announced by `session.thread_status_idle`, is one whose agent is awaiting input. A thread that has emitted `session.thread_status_terminated` accepts no further input. Even a `user.interrupt` that names a terminated thread returns a 400 error.

Termination has several causes. The thread may have been archived, or it may have encountered an unrecoverable error. An advisor thread also terminates when its consultation ends. Since both routine endings and failures produce the event, treat it as final without assuming that something went wrong.